Users of an interior-design assistant can swap out a room description they sent earlier, and the Claude API now rejects some of the requests that follow. The cause is the preserved-thinking check, which ties each thinking block to the conversation that produced it. Where the check is enforced, a request that fails it is rejected by default.

The developer can opt into dropping the failing thinking blocks instead, through a request field. That field requires a beta header, and so does the response's list of dropped blocks. Anthropic's Preserved thinking documentation names both, along with which models are checked, which changes with releases.

Dropped blocks are not billed, but the session can still cost more, because the model may think again to rebuild that reasoning. A dropped block also changes the messages cache from that point onward. Appending the new description avoids the edit.